Ravi, a product manager at a fitness company, is scoping live classes on Zoom's video technology. His designer wants a fully bespoke layout, while his engineer wants something that ships with little code. They need a rule for picking between the two approaches.

The SDK selection guardrail in the UI Toolkit runbook, part of the partner-built Zoom plugin in anthropics/knowledge-work-plugins, draws the line simply. The UI Toolkit is the choice for a low-code, prebuilt Video SDK UI. The raw Video SDK is the choice for full custom rendering and control. If Ravi's team accepts a ready-made interface, the UI Toolkit fits, and it still needs a Video SDK JWT generated on the server. If the designer's custom layout is a firm requirement, the runbook points them to the raw Video SDK.